**Summaries, draft comments and targeted checks on a pull request**

Reviewers want different things from a pull request: a summary of it, a focused review, drafts of review comments, or confirmation about one particular worry. Claude Code, Anthropic's coding agent, can deliver any of these after the pull request has been loaded into the session. Loading it requires a GitHub CLI that has been authenticated with `gh auth login` (needed once), and the command that does it is `/pr`:

```
> /pr https://github.com/example/api/pull/4471
> is the error handling solid?
```